**Availability briefing: where keep-tail compaction runs**

Keep-tail compaction is the form of on-demand compaction on Claude Platform that replaces a conversation's older turns with a summary and sends the last few turns after it verbatim. Its status is beta, and its beta header is `compact-2026-09-04`.

**Platforms.** Six platforms offer it, each in beta:

- Claude API
- Claude Platform on AWS
- Amazon Bedrock
- Amazon Bedrock (bedrock-runtime)
- Microsoft Foundry
- Claude Models on Google Cloud (Google managed)

One of them has a special condition. On Amazon Bedrock (bedrock-runtime), the feature is reached through the InvokeModel API, and the beta goes in the request body.

**Models.** The feature lists eighteen model IDs, shown here by family:

| Family | Model IDs |
| --- | --- |
| Fable | `claude-fable-5-2`, `claude-fable-5-1`, `claude-fable-5` |
| Mythos | `claude-mythos-5-2`, `claude-mythos-5-1`, `claude-mythos-5`, `claude-mythos-preview` |
| Opus | `claude-opus-5-6`, `claude-opus-5-5`, `claude-opus-5`, `claude-opus-4-8`, `claude-opus-4-7`, `claude-opus-4-6` |
| Sonnet | `claude-sonnet-5-6`, `claude-sonnet-5-5`, `claude-sonnet-5`, `claude-sonnet-4-6` |
| Haiku | `claude-haiku-5-5` |

**Reading the two lists together.** A model in the table is not necessarily offered with this feature on every platform. The Claude API covers all eighteen. The two Bedrock entries cover fewer and differ from each other: Claude Opus 5.6, for instance, is listed for Amazon Bedrock (bedrock-runtime) but not for Amazon Bedrock, while Claude Mythos 5 is listed for Amazon Bedrock but not for bedrock-runtime. A team planning a deployment should confirm the specific pair of model and platform.